**Q: I'm new to the Claude Compliance API. On a "knowledge document created" event I see both `memory_id` and `memory_version_id`. Aren't those the same thing? And one of my events has no `memory_version_id` at all.**

They identify different things. On `claude_security_knowledge_document_created`, the activity returned by `GET /v1/compliance/activities` when a knowledge document is created in a Claude Security scan project, `memory_id` ("mem_...") is the document. The `memory_version_id` field ("memver_...") is the version of that document that the change produced, and it links the event to the document's version history.

A missing value is expected occasionally. `memory_version_id` is optional and nullable, and it is absent in the rare case that no version identifier is available for the change. Write your parser so that it accepts the event without that field.